**To verify an ID token from Claude sign-in I need the public keys. Where do they come from?**

Fetch them from the key set URL that the discovery document publishes. For signing in with Claude, currently a Beta Service, the discovery document is here:

```
https://identity.anthropic.com/users/.well-known/openid-configuration
```

Its `jwks_uri` field points to the signing keys:

```
https://identity.anthropic.com/users/jwks.json
```

Have your verifier read the keys from `jwks_uri` instead of hardcoding them in source or configuration. Each key in the set has a `kid` and an `alg`, and the ID token's header carries the `kid` and `alg` of the key that signed it, which is how you select the right one.